**Defaults apply to Ruby model instances, not to hashes**

Leaving out `type:` works in two places in v2 of the Claude Ruby SDK, the version for Claude API version `2026-10-21`. One is a model instance whose required type has a single value:

```ruby
Anthropic::Beta::Sessions::BetaManagedAgentsTextBlock.new(text: "Hello Claude!")
```

The other is a call to `client.beta.sessions.resources.add`. A request written as a hash gets no such default, so entries like `{type: "user.message", content: [{type: "text", text: "Hello Claude!"}]}` keep both `type` keys when passed in the `events:` of `client.beta.sessions.events.send_`.